**Customizing how a compaction summary is requested**

After SDK-based compaction, a Claude agent continues from nothing but a summary, so the instructions that produce the summary matter. A developer using the Anthropic Python SDK tool runner (`client.beta.messages.tool_runner`, SDK 0.74.1 or later) can provide those instructions in their own words. The November 24, 2025 Claude Cookbook tutorial, aimed at older models or cheaper summarizers since Opus 4.6 is better served by server-side compaction, lists the optional field for this purpose: `summary_prompt` in `compaction_control`. Here `CUSTOM_PROMPT` holds the prompt text.

```python
compaction_control={"enabled": True, "summary_prompt": CUSTOM_PROMPT}
```